**What's the worst case if the credential that replaces our Claude IP allowlist leaks?**

It can do damage in both directions. Through the Admin API's IP allowlist endpoints (beta), whoever holds it can widen the list to admit every IPv4 address. They can also block every system that the allowlist covers except their own, and in a Claude Console organization that includes your production API traffic.

In Claude Enterprise, note that an Enterprise Admin API key with `write:ip_allowlist` keeps working after its creator changes role or leaves, so a staffing change doesn't retire it. Reserve that scope for tools that replace the list, and give `read:ip_allowlist` to tools that only read it.